**Scope of External Researcher Access Program credits**

External Researcher Access Program credits are the free credits that Anthropic grants to approved researchers working on high-priority AI safety and alignment topics. They pay for API use only, meaning calls to Anthropic's standard model suite through the API. They do not apply to the Claude web app, so a researcher approved for the program cannot spend them on usage in that app.